A museum kiosk runs on a language with no official Anthropic SDK, so its developer is writing his own reader for Claude's answers as they arrive piece by piece. He has set `"stream": true` on his Claude Messages API request and needs to know which messages to expect and in what order.

A streamed text response is made of Server-Sent Events, which come in this order:

1. `message_start`
2. `content_block_start`
3. `content_block_delta`
4. `content_block_stop`
5. `message_delta`
6. `message_stop`

Each event has an `event:` line with its name and a `data:` line with JSON. The `type` field in that JSON matches the event name:

```
event: content_block_stop
data: {"type":"content_block_stop","index":0}

event: message_stop
data: {"type":"message_stop"}
```

Because the two match, his reader can tell events apart by the `event:` line or by the parsed `type`.